**Testing a slash command before and after release**

Testing a Claude Code slash command continues past launch: watch for issues in production and improve the command using real usage data. Earlier on, validate while developing, script the checks so they can be repeated, and cover edge cases rather than only the happy path (the ordinary, successful use). Let other people try it before wide release, and keep test scenarios for regression testing. That makes seven practices, as listed in `testing-strategies.md`, a reference in the command-development skill of the plugin-dev plugin in anthropics/claude-plugins-official.